**Base URL and headers in the notion-api skill**

The notion-api skill belongs to the notion plugin in the anthropics/claude-tag-plugins GitHub repository. Its endpoint reference says that all Notion API requests go to `https://api.notion.com/v1/` and carry these headers:

```
Authorization: Bearer ${NOTION_API_KEY}
Notion-Version: 2025-09-03
Content-Type: application/json          # on any request with a body
```

The first two headers go on every call, while `Content-Type` applies to any request that has a body. For the official documentation, the reference points to `https://developers.notion.com/reference`.